Before implementing a feature with the Zoom Meeting SDK in an Electron desktop app, a developer should check the module docs, because support for features is not the same on every platform or in every version. The warning appears among the core notes of the Electron skill in the partner-built Zoom plugin, which lives in Anthropic's knowledge-work-plugins GitHub repository. That skill's name is `zoom-meeting-sdk-electron`.